# Requesting a Credential for Claude Tag from Another Administrator

A Claude Tag connector gives Claude its own credential for a tool, for instance a warehouse service account or a Datadog API key, so that it can act there from Slack channels. The person setting up Claude Tag is not always the person who administers that tool. In that case there are two routes: send the tool's administrator a setup link, or ask them to create the account and pass the credential to you.

For the second route, fill in the brackets of this message:

```text
Please create a service account in [service] for our Claude agent, scoped to [read-only / the specific project], and send me the credential through [your secrets channel]. It will be used by an org-managed agent, with the credential injected at a network proxy outside the agent's sandbox. Details: https://claude.com/docs/claude-tag/admins/add-connections
```

The message carries three pieces of information.

- **Scope.** The account is limited to read-only access or to a specific project.
- **Delivery.** The credential travels through your secrets channel.
- **Handling.** The recipient learns who uses the credential, an org-managed agent, and where it is applied: at a network proxy that sits outside the agent's sandbox.

Adjust the first sentence to fit the service. When the request goes to the owner of a cloud API such as AWS or GCP, ask for a dedicated IAM principal with the narrowest policy that covers the work.